A lab head wants her new hire to read with a purpose while deciding which project choices to lock in and which to leave open. Handing over a stack of papers without questions hasn't worked before.

The Skill 9 Meta-Framework in the scientific-problem-selection skill of Anthropic's Bio-Research plugin places a literature step at exactly this stage. Literature Integration Point 4 belongs to the Parameter Strategy phase (Skill 4), where a project's parameters are sorted into fixed and floating. It poses three questions to take to the literature: how did successful projects handle parameters, what parameter choices led to breakthroughs, and what over-constraints caused failures? The questions cover both good outcomes and cautionary ones, so the new hire reads for choices that paid off as well as for projects that held too much fixed.